Recorded all along but visible only later: that describes one type of event during a period when Anthropic's Compliance API is disabled. The organization has no read access to these events until the API is on again, and at that point a query to the Activity Feed returns them. This differs from ordinary new activity, which goes unrecorded. The events in question are Access Transparency events, and the behavior applies only to organizations enrolled in Access Transparency.